**`chunk_by_section`**

`chunk_by_section` is a Python helper function from the Claude Academy course "Claude with Google Cloud's Vertex AI". It performs the first step of the course's RAG (retrieval-augmented generation) flow: it takes a document's text and breaks it into logical sections, called chunks, that can be processed individually. In the course's example, the document being split is report.md.

```python
chunks = chunk_by_section(text)
```